A plan matrix and account context for customers, with plan mix and price moves stating the affected lines for merchants, identify the telecom sample. Memory, checkout, cart, plans, comparison, and search over the built-in components identify the retail one, whose operators get staged listing fixes and restocks, a daily digest, and a SQL view queried read-only by the analysis delegate. Each sample pairs a storefront with a merchant portal on fictional data, and both are vertical examples in the open-source Claude for commerce blueprint.